A travel-itinerary builder runs on Claude Models on Google Cloud (Google managed). Its developer has set buckets for the whole project and now wants different ones for a single user profile, planning to reuse the same token.

The two `data_controls` requests both set encryption keys or buckets, and both are sensitive actions, but they take different access token scopes:

| Target | Request | Scope |
| --- | --- | --- |
| Project | `POST /v1/organizations/providers/google/projects/{project_number}/data_controls` | `org:admin` |
| One user profile | `POST /v1/user_profiles/{user_profile_id}/providers/google/data_controls` | `user:developer` or `workspace:developer` |

The profile request therefore needs a token with `user:developer` or `workspace:developer` instead of `org:admin`, and its path is not under `/v1/organizations`. A Console Admin API key cannot send either request, even when an admin has allowed API keys to perform sensitive actions.